**Six ways a web search error is labeled (Claude Messages API)**

Code that handles failures of the `web_search` server tool in the Claude Messages API has six strings to match: `query_too_long`, `request_too_large`, `too_many_requests`, `max_uses_exceeded`, `unavailable` and `invalid_tool_input`. One of them is the value of `error_code`, which sits on an object found in the `content` of a `web_search_tool_result` block. The object's own `type` is `web_search_tool_result_error`.

```json
{
  "type": "web_search_tool_result",
  "tool_use_id": "srvtoolu_03",
  "content": {"type": "web_search_tool_result_error", "error_code": "max_uses_exceeded"}
}
```